**Q: How do I see an agent's version history in Claude Managed Agents, and how do I archive it?**

A: Both operations hang off the agent's own URL. Agents in Claude Managed Agents are versioned, starting at version 1, and every update adds a new version. A `GET` on the `versions` path lists them, and a `POST` to the `archive` path archives the agent. Here `$AGENT_ID` is the `id` returned when the agent was created, and the paths sit under `https://api.anthropic.com`:

```
GET  /v1/agents/$AGENT_ID/versions
POST /v1/agents/$AGENT_ID/archive
```

These shapes appear in the API reference of Anthropic's launch-your-agent skill.